**Our team runs everything in Hive. If I hook it up to Claude, can Claude only read my tasks, or can it change things too? And which kinds of records does it reach?**

It can do both. The Hive plugin from the Claude marketplace connects Claude to your Hive workspace so that Claude can find records and also update them. The record types named in the plugin's listing are projects, actions, comments, approvals, goals, resources, timesheets and CRM (customer relationship management) records. The list ends with "and more", so those eight types are examples and do not mark the limit. You could, for instance, ask Claude to find a project in your workspace and then update one of its actions.